**API, Opus 5.5. Want blocked requests retried on another model. Do I need to set anything up?**

Yes. Fallbacks on the Claude API are something you opt into and configure yourself. A fallback is the re-running of a request on a different model after the first model's safety classifiers block it. For Claude Opus 5.6, Opus 5.5, and Opus 5, the API doesn't do this unless you've set it up. Without that configuration, a blocked request comes back as a 200 response with a stop reason.

This differs from Claude on the web, Claude Desktop, Claude Mobile, and Claude Code, where automatic switching is already on by default. Anthropic's developer documentation has the details of API fallback setup.